Felix, a student who types fast, meant to upgrade Claude Code and swapped two letters. He knows that `claude "query"` starts a session with an initial prompt, so he wondered whether his typo had just been sent off as a question.

It had not. When a subcommand is mistyped, Claude Code suggests the closest match and exits without starting a session:

```text
$ claude udpate
Did you mean claude update?
```

Claude Code only offers the suggestion and then exits, so Felix is back at his shell prompt with the upgrade still to do. He retypes the command with the spelling it proposed:

```bash
claude update
```

That command updates Claude Code to the latest version.